# Data paths in Claude Science: retention, outbound requests, and exports

Claude Science is a beta set of research tools for Claude. Administrators who enable it meet three separate questions about data.

The first concerns retention. An organization with zero data retention (ZDR) for Claude Code cannot use Claude Science in chat. Its members may use it in Cowork on their own computers, but Cowork sessions fall outside ZDR. That Cowork path disappears when the organization also has HIPAA compliance enabled or applies a customer-managed encryption key to only some workspaces. A key that spans the whole organization carries further steps and limits.

The second concerns what leaves the organization. Access to research sites such as PubMed and UniProt from Cowork begins when an Owner turns on **Allow network egress** in **Organization settings > Capabilities** and then adds the sites from **Science sites** in **Organization settings > Claude Science**. Those sites become part of the organization's allowed domains. From then on Claude can send them data, and some can forward it. Team and Enterprise organizations that use Cowork because **Chat and Cowork unified** is off handle research sites the same way.

The third concerns retrieval. An Enterprise organization with the Compliance API turned on can fetch members' Claude Science chats using the chat endpoints that return any other chat in Claude. An export built only around sessions from the closed standalone Claude Science desktop app needs those chat endpoints added before it includes Claude Science chats from Claude. Some content is not returned by these endpoints, and Cowork sessions are retrieved as session transcripts.